**New to tool use here. One question to Claude sometimes takes ages and I can't tell if it's the model, my function, or repeated back-and-forth. How do I see inside?**

Use the tool runner with OpenTelemetry tracing on. In the Claude Python SDK, `client.beta.messages.tool_runner()` loops between Claude and your tools until Claude stops asking for one. A span is one timed step, and the runner produces three sorts: `anthropic.messages.tool_runner` for the loop, `anthropic.messages.create` for each request, and `anthropic.custom_tool_use <name>` for each execution of a tool you defined.

Count the request spans to get the number of round trips, and compare durations to find the slow step. A sample weather question on `claude-sonnet-5-5` took 1.94s, with requests of 1.31s and 0.59s. SDK tracing is in beta, so names can change.